While reviewing a teammate's recovery runbook, Tomás sees an option he has never met: `--rewind-files`. He runs `claude --help`, searches the output, finds nothing, and starts to flag the line as a typo.

The line is correct. The Claude Code CLI leaves `--rewind-files` out of its `claude --help` output, but it accepts the flag. The flag belongs to file checkpointing, the Claude Agent SDK feature that tracks changes made by the Write, Edit and NotebookEdit tools. It takes a checkpoint UUID, which is the UUID of the user message for a prompt that started a turn, and restores tracked files to that point:

```bash
CLAUDE_CODE_ENABLE_SDK_FILE_CHECKPOINTING=true claude -p --resume <session-id> --rewind-files <checkpoint-uuid>
```

Because the runbook calls `claude -p` directly, the environment variable at the start of the command is required.